**Comparison: how prices and records are handled in the inventory-planner skill**

The inventory-planner skill in Anthropic's Small Business plugin prepares purchase orders (POs) with the vendor's eventual bill in mind. A second skill, `ap-processor`, performs the three-way match, a check of what was ordered against what showed up and what was billed. Two sets of cases determine what Claude does beforehand.

**By what is known about the price**

| Situation | On the PO | In the vendor email |
|---|---|---|
| A last known price exists | Use it and say when it is from | A price check is one of the questions the email may carry |
| That price is stale | It is still usable if dated; four months old is fine | Include a price question |
| No price is known | Leave it blank and do not guess | The vendor will price the item |

An old price passed off as current sets up a variance argument later. A one-line question such as "is this still USD 14.80 a case?" heads off the variance that `ap-processor` would otherwise flag on the bill's arrival.

**By whether a ledger is connected**

| Situation | Where approved POs go |
|---|---|
| QuickBooks or NetSuite connected | Into the ledger, so `ap-processor` can run the three-way match when the bill arrives |
| Neither connected | Into files, and Claude tells the owner these are the matching record |

The skill's reason for keeping the files and pointing them out is that a PO nobody can locate later has no way to catch an overbilling.